`documents-reader-mcp`, a reader agent of the Claude for Healthcare contracts skill, is granted exactly five engine tools: `find` and `coverage`, which are its only writes, plus `doc_search`, `doc_text` and `shard_prompt`. It gets no `sql`, `write` or `drop`, and neither of the two tools that accept a directory. This allowlist replaced an earlier wildcard that granted all of them. The restriction holds only when the plugin's own reader agents spawn, so the sweep instructions refuse to substitute a general agent if the readers are missing.